An Enterprise Frontier Safeguards (EFS) configuration is not retroactive. This Anthropic beta, which provides Zero Data Retention with customer-owned storage, applies from the time the setup takes effect in a Claude workspace. Traffic sent earlier isn't covered. Any data written before that point remains in the place where it was written until it expires.